**How do I let my teammates leave feedback on a page Claude Code published?**

*I made an artifact for a design review and want coworkers to comment on it. Can Claude deal with their notes too?*

Yes to both. An artifact is the live web page that Claude Code publishes from your session to claude.ai. Open it in your browser, use the **Share** control in the page header to bring up the share dialog, and give the people in your organization the **Commenter** role. They can then comment on the page. Sharing within an organization is offered on Team and Enterprise plans.

Claude can also read those comments and reply to them, provided you run Claude Code v2.1.221 or later. It replies only in threads you have activated by sending it a comment.